A tabletop game designer, Ines, wants to turn free-form character sketches into name-and-value pairs. Her tool accepts any fields, which leaves her unsure how Claude will know what to put in it. With Claude's tool use and an open-ended schema, `{"type": "object", "additionalProperties": True}`, the prompt supplies that guidance.

The Claude Cookbook's JSON extraction recipe (April 3, 2024) does this in Python for `claude-haiku-5-5`. Its prompt says that `print_all_characteristics` takes an arbitrary number of inputs, explains the roles of key and value, and gives two sample pairs, `age: 28` and `eye_color: green`.

```python
query = """Given a description of a character, your task is to extract all the characteristics of the character and print them using the print_all_characteristics tool.
The print_all_characteristics tool takes an arbitrary number of inputs where the key is the characteristic name and the value is the characteristic value (age: 28 or eye_color: green).
<description>
The man is tall, with a beard and a scar on his left cheek. He has a deep voice and wears a black leather jacket.
</description>
Now use the print_all_characteristics tool."""
```

Ines replaces the `<description>` text with her own sketch.